A customer-experience analyst has limited time to review test results for a system where a dispatcher relays short summaries between specialists. She wants to look first where information is most likely to go missing.

The answer key of the support-desk example in anthropics/single-agent-loop-kit points to requests that span two areas. In that example, a router plus six subagents for the made-up company Tamberwick Home, tasks t11 and t12 in `evals/golden.jsonl` each cross two domains. According to the key, these are where a router that passes summaries between specialists is most likely to drop something.

They belong to the group t01 to t12, which covers each domain, so she finds them just before the `break-check` tasks t13 to t19 and reads their results closely.